Less time spent jumping between tools, and more time spent understanding what the telemetry is saying: that is the benefit one Claude marketplace listing presents for its plugin. The same listing describes exploring and debugging issues through natural language, with Claude working on logs, metrics and traces. It belongs to Coralogix, the plugin for Coralogix observability data.